**`v1a,` signatures on MCP Events webhooks**

A `v1a,` signature is an ed25519 signature that an MCP server can put on each Events webhook delivery. The server publishes the public keys in its Server Card, under:

```text
extensionsInfo["io.modelcontextprotocol/events"].webhooks
```

When you choose **Use the Inspector's receiver** in the MCP Inspector web client, the subscribe form lists those keys by `kid`, plus any egress IP ranges, provided the card is trusted. Trusted means fetched over HTTPS from the remote URL's own origin with no cross-origin redirect. Otherwise the form explains why they aren't used.